`/ai-governance-legal:reg-gap-analysis` is the regulation gap command of the ai-governance-legal plugin, published in the anthropics/claude-for-legal repository. It diffs a new AI regulation against the team's posture. The comparison shows two things: the gaps the new rule opens and the remediation it forces. Its output, like everything the plugin produces, is a draft for an attorney to review.

```
/ai-governance-legal:reg-gap-analysis
```